Can a status line built from Claude's notes between tool calls go together with zero data retention (ZDR)? It can, as the feature behind those notes is ZDR eligible. The exception to keep in mind concerns Covered Models, which are subject to restrictions. The feature in question is progress updates, in beta on Claude Platform and displayed through the Messages API setting `thinking.display: "updates"`.